**How to set up Claude Tag for on-call triage**

These steps follow the "Claude on call" example setups in Anthropic's Claude Tag guide for startups (November 13, 2026). Triage means taking the first look at incoming alerts and reports. The guide says it is usually the first task teams hand to Claude, because Sentry errors, Datadog alerts, customer bug reports and support requests make these channels noisy.

1. **Add @Claude to a Slack channel that holds the team's context.** The example channels are #on-call, #alerts-ci, #deploy-watch and #support-escalations.
2. **Add connectors.** The guide lists GitHub, GitLab, Sentry, dbt, PagerDuty, Linear, Datadog, Jira, Grafana and incident.io.
3. **Post the starter instruction:**

```
@Claude remember for this channel: monitor alerts and immediately triage each one in its own thread. Check for an existing ticket. Query the data first, then theorize, and separate what you verified from what you inferred. If it's real, name the likely root cause with links, tag the owner, and open a draft PR only if the fix is contained. If no action is needed, say so. After each incident, add what you learned to [lessons file].
```

4. **Choose threads and routines.** The examples are incident response, a morning incident digest, a Monday on-call handoff, a daily health summary and an hourly incident recap.
5. **Assign and steer tasks as a team, and keep a reviewer.** In the setups the guide describes, a person reviews each fix before it merges.

In those setups, Claude reads every item on arrival, investigates the codebase and the tools it can access, and shares its findings. A contained fix becomes a draft pull request (PR), and anything else goes to the right person with the investigation attached. The guide says the first pass is often finished before the on-call engineer opens their laptop, and that only genuinely new problems need someone to begin the investigation themselves.